**Finding machines with a failing policy helper**

Eight telemetry values signal that a Claude Code policy helper's most recent run failed: `"bad_path"`, `"not_a_file"`, `"exit_nonzero"`, `"timed_out"`, `"oversize"`, `"parse_failed"`, `"envelope_invalid"`, and `"schema_rejected"`. A helper whose output is acting as the managed settings reports `"ok"` instead. A machine without a helper, or one whose helper is configured by something other than an MDM policy or managed settings file, reports `"none"`. All of these come from `managed_settings.helper.state` on the `claude_code.managed_settings_resolved` OpenTelemetry event, sent by Claude Code v2.1.274 and later.